The poll-before-archive pattern for Claude Managed Agents checks a session's status up to 10 times, 200 ms apart, before archiving. In the TypeScript SDK it reads:

```ts
let s
for (let i = 0; i < 10; i++) {
  s = await client.beta.sessions.retrieve(session.id)
  if (s.status !== 'running') break
  await new Promise(r => setTimeout(r, 200))
}
if (s?.status !== 'running') {
  await client.beta.sessions.archive(session.id)
}
```

The last `if` is needed because the loop also ends when its attempts run out. A session that is still `running` after those 2 seconds is not archived; it is left to settle or escalated. The status alone is not enough while a workflow run is open.